**Changing some details of a registered customer**

When one detail about a registered end customer changes, a platform does not need to resend everything else stored for that customer. In Anthropic's beta User Profiles API, omitted fields keep their existing values, so the platform can send just the fields it wants to alter. The operation that behaves this way is Update User Profile, a `POST` addressed to a specific profile ID:

```
POST /v1/user_profiles/{user_profile_id}
```